Preparing for a Monday meeting, the head of a furniture store's online team asks for one league table of every promotion, best to worst, including a newsletter she remembers sending. The marketing-campaigns skill of the merchant agent in Anthropic's commerce-agents repository asks Claude for a different layout. Acquisition campaigns and retention sends are reported side by side, each with the measurable it is judged on, rather than ranked on one number. The two kinds are read differently: attributed revenue against spend for acquisition, and later behavior against the audience's usual rate for retention. The review's figures are shown with the tool `present_metrics`.

The review covers the campaigns that `get_campaign_performance` returned. If the newsletter is not among them, the skill tells Claude to report it as not visible to this flow.